**Can I download an image or PDF from a session transcript?**

*A user shared a screenshot in a Cowork session, and the Compliance API gave me `[image content not shown]`. Am I missing an option?*

No option will return it, because Compliance API session transcripts never include raw file bytes. What you found is the behavior for local sessions, which run on users' machines. Each image, PDF, or other binary or structured block is replaced by a placeholder `text` block, for example `[image content not shown]`, with `truncated` set to `true`.

Remote sessions, which run in the cloud, handle this differently: non-text blocks are omitted. A remote transcript therefore won't carry the placeholder you saw.